**`type` and `id` in the Get RBAC Group response**

`type` and `id` are two fields in the example response of the Claude API's Get RBAC Group endpoint, which retrieves an RBAC (role-based access control) Group by ID for Claude Enterprise organizations only. The `type` field has the value `"rbac_group"`. The `id` field is a string that begins with the prefix `rbac_group_`. This excerpt shows both:

```json
{
  "id": "rbac_group_012rppKaSVsmTo6NqRDXQXNF",
  "type": "rbac_group"
}
```